**`bill_to: "self"` and the organizations that can't use it**

`bill_to: "self"` in `billing_policy` makes a Claude API request one that your own organization pays for. In Claude Platform OAuth linked billing (beta), it's the usual way to serve a customer whose billed request was refused:

```json
"billing_policy": { "bill_to": "self" }
```

The fallback isn't available to an organization that Anthropic has limited to billing customers, since it can't pay for requests itself. When such an organization receives `403 linked_billing_required`, the fix is to send the request as one that the customer pays for.